On Monday mornings an engineering manager at a game studio needs to know which pull requests are still open, who wrote them, and whether the automated reviewer keeps raising the same kind of issue across the team's work.

The Greptile plugin for Claude Code provides tools for this. Greptile is an AI-powered code review agent that integrates with GitHub and GitLab. Its plugin offers three groups of tools that match the manager's questions. The first manages pull requests: it lists them and filters them by repository, branch, author or status. The second gives access to detailed code reviews. The third searches across all feedback that Greptile has generated. With a Greptile API key set up, he can begin with "list my open pull requests" and look for a recurring theme with "search for comments about error handling".